JSON requested only through the prompt, used when structured outputs aren't an option, often arrives from Claude Sonnet 5.5 after a stretch of visible working. The final JSON usually holds the right answer, but a parser that treats the whole reply as JSON fails on it. Two measures help. Extract the last JSON value in the response. Also consider `xhigh` effort with adaptive thinking, where Claude Sonnet 5.5 nearly always returns the JSON by itself and total output tokens stay about level with `high`.